Leaving a required body parameter or property unset in the Anthropic Java SDK normally ends with an `IllegalStateException` from `build()`. A developer who wants the omission on purpose can get past that check by giving the builder method a marker for a missing value, which is `JsonMissing.of()` in `com.anthropic.core`. On a `MessageCreateParams` builder it looks like this:

```java
.messages(JsonMissing.of())
```

The object then builds, and the error arrives from the Claude API when `create()` is called. Not every required parameter can be dropped this way.